For Claude to read your headcount files and save its reconciliation next to them, the files need to sit together somewhere it has been allowed to reach. Gather the Workday export, the headcount plan, and the payroll register in one location, such as `FY26-Close / Headcount / March`, and give Claude access through the Claude desktop app. In Claude Cowork, that location is called the working folder.